**Writing a runbook for Idira SWA plus Claude API. Does it matter where, or as whom, the engineer decodes the token?**

It does. The goal is to see what Idira Secure Workload Access (SWA) issues to this particular workload, so decode the JWT-SVID, its short-lived SPIFFE identity token, where the workload runs.

For Kubernetes, have the engineer use `kubectl exec` in the application container. For VMs and bare-metal hosts, the command should run as the workload's user.

Add a warning to the runbook as well: never paste a JWT-SVID into a web-based decoder. It is a live credential, the same one that the workload exchanges for an Anthropic access token through Workload Identity Federation. Command-line options cover the need: `jq` on the spiffe-helper token file, or a short Python script for token-provider setups.